Deploying to production comes last, after an end-to-end test, in the recommended sequence for building a Zoom Team Chat bot backed by an LLM. Before that test come four construction stages: a basic chatbot to start, then the LLM integration, then intent parsing, then REST API calls for meetings. This six-stage order is given as "Next Steps" in the LLM-powered Team Chat bot use case of the Zoom plugin, a Claude plugin for planning, building and debugging Zoom integrations, hosted in anthropics/knowledge-work-plugins on GitHub.